**My script takes the last item of an Agent Skill's versions list as the newest and loops on `has_more`. After removing the Skills beta header it picks the wrong version. What happened?**

Both assumptions belong to the beta. With `skills-2025-10-02`, Claude Skills API lists return `{ data, has_more, next_page }` and versions arrive oldest first. Without the header, lists return `{ data, next_page }` with no `has_more`, and versions arrive newest first, so the most recent one leads the list.

Page size is set by `limit`, which accepts 1 to 1,000 and defaults to 20. Discard any page cursors saved under the beta as well: a cursor from one shape isn't valid on the other.